**Why are the orchestration mode reminders in Anthropic's Claude API example so terse?**

*I expected the system messages to repeat all the multiagent rules. They're barely a sentence. Am I missing a longer version?*

The brevity is deliberate. These reminders, sent as mid-conversation system messages where the model and platform support them, have two jobs: flip the mode, and point to the description of the Workflow tool (the tool that fans tasks out to parallel subagents). The heavy instructions are kept in that description. Here are the refresher and the exit notice in Python:

```python
MODE_REFRESH = "Orchestration mode is still on. Use the Workflow tool; see its standing consent section."
MODE_EXIT = (
    "Orchestration mode is off. The Workflow tool's standard opt-in rule applies again."
)
```

Both name the tool and defer to its rules without restating them.